# Worked Example: Waiting for and Collecting a Batch (Claude API, Rust)

Suppose a Rust program has a collection named `requests` with two `BatchCreateRequest` entries, labeled `request-1` (summarize Hamlet) and `request-2` (summarize Macbeth). Each was made with `BatchCreateRequest::builder().custom_id(id).params(params).build()`. The task is to submit them to the Claude Message Batches API, wait, and report any failures.

The wait uses tokio's timer, so the project first needs `cargo add tokio --features time`.

```rust
let batches = client.messages().batches();
let mut batch = batches.create(requests).await?;

while batch.processing_status != MessageBatchProcessingStatus::Ended {
    tokio::time::sleep(std::time::Duration::from_secs(60)).await;
    batch = batches.retrieve(&batch.id).await?;
}
```

`create` returns the batch, and the loop tests its `processing_status`. Each pass sleeps for one minute and then overwrites `batch` with a fresh copy from `retrieve`. Without that reassignment, the loop would test the original status forever.

After the status reaches `Ended`, the program opens the result stream:

```rust
let mut results = batches.results(&batch.id).await?;
while let Some(line) = results.try_next().await? {
    let id = line.custom_id;
    if let MessageBatchResult::Errored(result) = line.result {
        eprintln!("[{id}] {:?}", anthropic::ErrorEvent::from(&result.error).kind());
    }
}
```

`try_next()` supplies lines until none remain. A line has two fields to read: `custom_id`, the label given at build time, and `result`, the outcome. This pass looks only at the `Errored` variant, wrapping `result.error` in `anthropic::ErrorEvent` to obtain its kind. If the Macbeth request had failed, the log entry would begin with `[request-2]`.